An online furniture shop lets an agent tidy its product catalog, and the merchandising lead wants to approve certain edits before they happen. The developer's plan is to collect pending approvals quietly and deal with them all once the run is over.

Claude Managed Agents expects the answer during the run. Tool-use events on a session's event stream carry an `evaluated_permission` field. When its value is `ask`, the call is paused for confirmation, and the client must answer by sending a `user.tool_confirmation` event. That duty covers every such event, and the time to act is when the event arrives.

In practice the event loop checks `evaluated_permission` on each tool-use event. On `ask`, it shows the call to the merchandising lead right away and sends `user.tool_confirmation` with the decision. Saving approvals for the end fails because a paused call waits indefinitely.